A lawyer who has just joined an engineering firm's legal department asks which parts of the team's Claude setup deal with agreements and which deal with regulations. Three of the skills in Anthropic's Legal Productivity Plugin answer his question, a skill being a packaged area of know-how. The `contract-review` skill covers playbook-based contract analysis, deviation classification and redline generation; the playbook is the team's record of standard positions, and redlines are proposed edits to contract text. The `nda-triage` skill covers screening criteria for NDAs (non-disclosure agreements), classification rules and routing recommendations. The `compliance` skill covers privacy regulations (GDPR, CCPA), review of DPAs (data processing agreements) and data subject requests. He should know that the default playbook examples reflect U.S. positions (Delaware, New York, California), and teams under other legal systems must customize the playbook before relying on the analysis.